**Q: New to this. How do developers log in to the Claude apps gateway, and where do I control who's allowed in?**

Sign-in goes through your identity provider (IdP), the system that manages your organization's user accounts. The Claude apps gateway connects to it over OpenID Connect (OIDC), and you configure that connection in the `oidc` section of `gateway.yaml`. This section covers the issuer, the client, and the claim mapping, and it is also the place that decides who may sign in. It is one of the five required sections, so a `gateway.yaml` must include it. Reference `client_secret` through `${VAR}` or `${file:/path}` rather than typing the secret into the file.